**I've been using Claude heavily and want to keep the context lean. Which of my customizations cost space all the time, and which only on demand?**

Three things take up room in Claude's context window in every chat: the system prompt that Anthropic writes, your own instructions, and memory, the notes Claude keeps when memory is turned on.

Skills and files are lighter. A skill, which is a set of instructions for one kind of job, takes little room until it is used. Files in a folder that Claude can reference behave the same way, with one catch: that saving does not hold for files in a Claude project, where Claude can read all of them in every chat. To keep reference files on demand, a connected cloud drive or a folder on your computer fits.